**Mobile app restriction by custom role (Claude Enterprise)**

Mobile app restriction, the Claude setting that controls whether members reach their organization from the Claude mobile apps, can also be set for each custom role on Enterprise plans. Owners on both Team and Enterprise plans have the setting itself, with its options No restriction, Block unmanaged apps, and Block all mobile apps. Anthropic describes the per-role control for Enterprise.